**Finding the capability value for a Claude Code feature**

To declare features for a model pinned on a third-party provider, start from the feature you need. The `/effort` command and effort levels come from `effort`, while the `xhigh` and `max` levels have their own values, `xhigh_effort` and `max_effort`. Extended thinking is `thinking`. Reasoning that adapts its thinking to task complexity is `adaptive_thinking`, and thinking between tool calls is `interleaved_thinking`. Unlisted features are turned off, so join every supported value with commas in the `_SUPPORTED_CAPABILITIES` variable:

```bash
export ANTHROPIC_DEFAULT_OPUS_MODEL_SUPPORTED_CAPABILITIES='effort,xhigh_effort,max_effort,thinking,adaptive_thinking,interleaved_thinking'
```